**What an appended `messages` list contains at each Claude API request**

`messages`, when kept as one list and appended to, makes every new Messages API request carry the complete prior context. In a Python agentic loop (code that runs tools repeatedly until Claude stops asking for them), it begins with the user's original request. Each pass adds Claude's reply and then a user message with the tool results. After a single pass, the list sent to the API holds three entries: the request, the assistant reply and the results. Later passes extend the same list.